**Once a Claude stream is done in Java, what are my options for pulling the result out of the accumulator?**

`MessageAccumulator`, the Anthropic Java SDK helper that builds a final message from stream events, has two forms of the same method.

```java
accumulator.message();               // the Message
accumulator.message(BookList.class); // the typed message, for structured output
```

The form without arguments returns the `Message`, which carries content, tool calls, stop reason and usage. It throws unless the stream was read to its end. The form that takes a class is for structured output: pass the class that describes your output, `BookList` in this example, and you receive the typed message.